**Q: What goes in `bundle_id` when listing Claude Tag credentials? The Bundle's name?**

It takes the Bundle's identifier, which is a string beginning with `capp_`. In the Claude API's beta List Bundle Credentials endpoint for Claude Tag, `bundle_id` is a path parameter, so the value goes into the URL itself. For a Bundle whose ID is `capp_011CZkZjLP1cWxj5EtMmdgbq`, the request is:

```
GET /v1/organizations/claude_tag/bundles/capp_011CZkZjLP1cWxj5EtMmdgbq/credentials
```

Be careful not to mix it up with the ID of an individual credential. A credential returned by this endpoint has its own `id`, such as `apc_01SvpyRQK3nN6eH9uhRA7n1q`, and the path needs the `capp_` ID of the Bundle that holds it.